**Q: I remember social logins being plain OAuth, where you get a token and then guess who the person is. Does Claude's login tell me the identity properly?**

It does, because signing in with Claude (in beta) is built on OpenID Connect (OIDC), running on Claude Platform OAuth. Anthropic plays the role of OpenID provider. Every sign-in runs as an authorization code flow with Proof Key for Code Exchange (PKCE): your app sends the user to Claude, a code comes back, and the app trades that code for a signed ID token.

That token carries the details the user approved, namely an identifier for their account and, if your app requested them, their email address and name.